**What helper agents come ready-made in the Agent SDK workshop breakouts, and which model do they run on?**

Six pre-built sub-agents, each with a single role, are available in the Agent SDK workshop (anthropics/agent-sdk-workshop), and all six run on the haiku model:

- `researcher` gathers info on a focused question.
- `summarizer` condenses long content into key points.
- `classifier` categorizes or routes items.
- `verifier` fact-checks specific claims.
- `writer` polishes rough notes into clean prose.
- `procedure_runner` walks through checklists step by step.

List the ones you want in the breakout's Python `config.py`:

```python
SUBAGENTS = ["classifier", "writer"]
```

Three of them need tool categories enabled in `TOOL_CATEGORIES`: `researcher` needs at least `knowledge`, `verifier` needs `knowledge`, and `procedure_runner` needs `ops`.